**Extra skill material that Claude opens on demand**

Some content in a skill does not have to be read for every task. An author can bundle it as additional files inside the skill directory, where Claude may choose to explore and find it only when the need arises. Anthropic's guide to building skills for Claude calls these linked files. They are the last of the three levels of progressive disclosure, the design the guide credits with minimizing token usage.